An event planner gave Claude a large task in Cowork, comparing venue quotes across a folder of files. Before anything ran, an explanatory message appeared that she had never seen, and she wondered whether she had triggered an error. Her colleague, who used Cowork daily, said he no longer saw it.

Both experiences matched a change in Claude Desktop v1.15962.0 (2026-06-25). In Cowork, that release added a prompt shown before Claude runs a dynamic workflow, and its purpose was to explain what workflows do. It was a one-time prompt, which is why the colleague had met it once and not again.

The planner had nothing to fix. The message was an introduction to workflows, placed ahead of the run, so she read the explanation and carried on with the venue comparison.